**Refreshing the timestamp in an old reminder**

*Each request, I rebuild my history from templates. My one-turn system reminders include the current time, so old ones get new timestamps. Claude no longer sees them anyway, so no harm?*

There is harm. In the Claude Messages API, a system message with `clear_at: "next_user_message"` (beta header `mid-conversation-system-clear-at-2026-08-21`) stops rendering after the next user message, yet it remains part of the history. Every later request must resend it in `messages` byte-for-byte. Don't drop it, change when it clears, or regenerate it with a fresh timestamp.

On models with preserved thinking, such an edit makes every later thinking block fail the prefix check, and the request can get a 400 error. Store the exact message you sent and replay it. A cleared message adds no input tokens to usage.